Jamal automates chores for a small logistics firm. He has already connected Claude Code to an MCP server, a service that exposes tools to it, and he wants one of those tools to fire whenever a certain event happens in a session. His first idea is to write a wrapper program that calls the server, which feels like needless plumbing.

Claude Code 2.1.118 offers a shorter path. Hooks, the handlers that Claude Code triggers on events, can invoke MCP tools directly. The hook declares this through its type:

```
type: "mcp_tool"
```

With `type: "mcp_tool"`, the hook itself calls the MCP tool, so Jamal does not need his wrapper in between. The value is written in lowercase with an underscore, and it works from version 2.1.118 onward.